Someone who wants Claude to work with stock market data can find a plugin for that purpose in the Claude marketplace. The short description on its listing reads "Access stock market data", and the same page offers an "Add to Claude" link, which opens in a new tab. The plugin is called Financial Datasets, and the address of its listing is claude.com/marketplace/plugins/financial-datasets.